Earnings figures remembered from training are outdated, so Claude is told never to use them in an earnings update and not to depend on its knowledge cutoff. It is instructed instead to search actively for the most recent materials. This rule comes from `workflow.md` in the earnings-analysis skill of the earnings-reviewer plugin (anthropics/financial-services), which describes the use of outdated earnings data as "the #1 mistake in earnings analysis."